The standard retention policy is what governs Skill data on the Claude Platform. A developer checking which Claude API features qualify for zero data retention, abbreviated ZDR, should count this one as ineligible. The feature concerned is Agent Skills used through the API, meaning the folders of instructions, scripts, and resources that a Messages API request names in its `container` parameter.